Plugins in Claude Desktop's Code sessions behaved differently from v18.57950.1 (2026-12-08) in organizations that turn off local MCP servers. There, most plugins' local servers did not start, and the session said so. The release carried a warning for hooks: any hook that checks actions through such a server had to be changed before the update was installed.